**When `user.groups` is omitted**

`user.groups`, the comma-separated list of identity provider groups on telemetry, is left off a user's Claude Desktop and Cowork exports by the Claude apps gateway in two cases. One is a group list longer than 255 characters once percent-encoded. The other is a group name that contains a comma or an equals sign. The gateway omits the attribute entirely rather than truncating it. Terminal sessions for that same user still carry the full list.